`model`, `max_tokens` and `messages` are the three arguments of a simple Messages API call in the Anthropic Python SDK. The `messages` value is a list of dictionaries, each with a `role` and a `content`. After `client.messages.create` returns, the program loops over `response.content` and prints `block.text` only for blocks whose `type` is `"text"`, because other kinds of block can appear in the list.

```python
import anthropic

client = anthropic.Anthropic()
response = client.messages.create(
    model="claude-opus-5-6",
    max_tokens=16000,
    messages=[{"role": "user", "content": "What is the capital of France?"}],
)
for block in response.content:
    if block.type == "text":
        print(block.text)
```